**Questions and Answers: Epiq Discover Tools for Claude**

*What is Epiq Discover in the Claude marketplace?*
It is a marketplace listing, at claude.com/marketplace/plugins/epiq-discover, that provides tools for the Epiq Discover eDiscovery platform. It can be added to Claude from that page.

*Whose access does Claude use when it calls these tools?*
The authenticated user's. All calls run as that user, and whatever the tools return is limited to what that user's permissions cover.

*Can the tools do processing work, or only look things up?*
They can run heavy document jobs. The jobs named for Epiq Discover are OCR (optical character recognition), imaging, exports, and near-duplicate detection with threading, which the listing abbreviates as "near-dupe + threading."

*What comes back when a long operation is started?*
A job handle. Long-running operations hand back this handle, and it serves as the reference for tracking the work.

*How is progress checked?*
By polling with the `get_jobs` tool. The `waitUntilDone` option is described as working well for short jobs.

*Where does the output of a job appear?*
A finished job carries a `downloadHandle`, which is the handle for its output. The job handle tracks the work while it runs, and the `downloadHandle` arrives with the job once it is done.

*Does the permission rule change for jobs?*
The rule applies to every call, so calls that start a job or poll it with `get_jobs` also run as the authenticated user, with results scoped to that user's permissions.